**Q: I've hit my cap on Claude Max in the middle of a project, and I apparently have something called a "limit reset." What does it do, and does it only help with the short session cap?**

It covers more than the short cap. If you have a limit reset on the Claude Max plan, you can use it to bring your five-hour session limit or your weekly usage limits back to full. So it can help whether the five-hour limit stopped you or a weekly one did. This option applies only if you actually have a limit reset to use.